The page https://platform.claude.com/docs/en/release-notes/system-prompts/claude-fable-5-1 publishes the system prompt for Claude Fable 5.1, meaning the prompt that the model uses on claude.ai and in the Claude apps. It is filed with the Claude Platform release notes, under `system-prompts`. The final segment of the address matches `claude-fable-5-1`, the model's ID on the Claude API. Claude Fable 5.1 is a legacy model that remains available, and Claude Fable 5.2 is the current Fable model.